**New to this. What are the actual steps to hook our Claude Enterprise org up to a security vendor?**

There are two steps. First, ask your organization's Primary Owner to enable the Claude Compliance API, the interface these vendor integrations are built on. Only the Primary Owner can enable it. An access key is then created, and Owners can create keys limited to their own organization.

Second, connect your instance to a supported security platform. Setup guides are available for this part. After that, Claude activity flows into the dashboards and workflows your team already uses for other applications. These steps apply to Claude Enterprise; Claude Platform customers contact their Anthropic sales team instead.